Claude Cowork champions, the enthusiastic adopters who drive peer adoption during an organization's rollout, need equipping before launch. They should receive early access so they build fluency ahead of everyone else. They also need talking points on three subjects: the differences between Claude Cowork and Chat, who to contact for help, and how to report issues. Beyond that, the organization should create a dedicated communication channel where champions share wins, tips and common questions, and it should recognize and reward their contributions.